**`nest_asyncio.apply()` in the LlamaIndex ReAct agent tutorial**

`nest_asyncio` is imported and applied at the start of setup in the Claude Cookbook's LlamaIndex ReAct agent tutorial (March 2024), a Python notebook. The tutorial gives its reason in a code comment: llama-parse is async-first, and running the async code in a notebook requires `nest_asyncio`. The two lines come before the Claude API key is set and before the LLM and embedding model are configured.

```python
import nest_asyncio

nest_asyncio.apply()
```